**Once I send back the output of a tool that Claude's script called, does the script start over? And is the next response always the answer?**

Neither. In programmatic tool calling on the Claude API, where Claude's code calls your tools inside a code execution container, the code continues from the point where it was waiting and works on the result you supplied. The response to your continuation request can go one of two ways. The code may need more tool results, in which case it pauses again with further programmatic `tool_use` blocks. Otherwise the code execution finishes and Claude carries on with its turn. Your client should handle both outcomes on every continuation.